**Q: How do I know it's time to write my own verification loop for Claude Code, and where do I begin? I've got one old project and one I'm about to start.**

For the existing project, the sign is that you keep making the same small corrections every time Claude implements a new feature. Delba de Oliveira's July 22, 2026 article on verification loops advises starting by writing down everything you find yourself doing each time. For the new project, where you're still figuring out how it should behave, the article advises writing the best-practices version in plain English, the way you'd hand it to a new teammate on day one. A verification loop is a cycle in which Claude checks its work and attempts to fix it.